**`CLAUDE_CODE_DISABLE_1M_CONTEXT=1` with an unrecognized `[1m]` ID**

`CLAUDE_CODE_DISABLE_1M_CONTEXT=1` makes Claude Code size an unrecognized model ID that contains `[1m]` like the same ID without it. Otherwise `[1m]`, in any casing, leads Claude Code to assume a 1M window, and a value under 1M in `CLAUDE_CODE_MAX_CONTEXT_TOKENS` doesn't apply alone. Setting both corrects the window and keeps proactive compaction:

```bash
export CLAUDE_CODE_DISABLE_1M_CONTEXT=1
export CLAUDE_CODE_MAX_CONTEXT_TOKENS=400000
```

When the declared window exceeds 200K, as it does here, expect a warning that the 200K limit isn't enforced.